**Q: This is my first MCP server in TypeScript, and it compiles. How am I supposed to know that it really works?**

The Node/TypeScript SDK v2 guide of the mcp-builder skill, in Anthropic's anthropics/skills repository, recommends writing a self-check script. The script launches the built server, calls its tools the way a client would, and exits with a non-zero code if anything fails. Run it after each change together with `npm run build`, as the guide's example does:

```bash
npm run build && npm run smoke
```

The guide's sample script checks tools named `example_get_user` and `example_search_users`, so swap in your own server's tool names and adapt the assertions to match.